An agent built on the Claude API thinks, writes text and calls tools, and every one of those activities consumes tokens. One request setting scales the spending on all three: effort. Its reach goes past the single response, because an agent running in a loop usually makes a different number of calls once the level changes. A developer should not carry an expected split between thinking, text and tool calls over from one Claude model to another, since the proportions are specific to each model.